**My Python code gets a 404 when continuing a Claude message thread. How do I tell thread errors apart programmatically?**

Read the error code in the error body, at `error.details.error_code`. For message threads (beta `message-threads-2026-08-12` on the Messages API), that field carries values such as `thread_not_found`, which comes with the 404 when a thread can't be continued. Catch `anthropic.APIStatusError` and dig the code out defensively, so a missing key or a body that isn't a dict gives `None` instead of a second exception:

```python
def error_code(e: anthropic.APIStatusError) -> object:
    body = e.body if isinstance(e.body, dict) else {}
    return ((body.get("error") or {}).get("details") or {}).get("error_code")
```

Call this function in your `except` block and branch on the value it returns.